**`initialize` handshake (removed) and per-request `_meta`**

The `initialize`/`notifications/initialized` handshake of the Model Context Protocol (MCP) was removed by specification revision 2026-07-28, which made the protocol stateless (SEP-2575). In its place, every request carries two keys in `_meta`:

- `io.modelcontextprotocol/protocolVersion` holds the request's protocol version.
- `io.modelcontextprotocol/clientCapabilities` holds the client's capabilities.

When the versions do not match, the request returns `UnsupportedProtocolVersionError`.